Short `host:container` volume lines are what an orchestra's IT volunteer has always written, so he wonders how to lay out the files for the container that links the sheet-music catalog to claude.ai. That container is `tunnel-client`, part of a Claude Enterprise MCP tunnel stack on Docker Compose.

The reference Compose file uses the long form for every file mount in `tunnel-client` and in the proxy, `mcp-proxy`: `type: bind`, `read_only: true` and `bind: {create_host_path: false}`. The client takes two files, its config and the connect token that an Owner created on the tunnel's page:

```yaml
    command: ["connect", "--config=/etc/tunnel-client/config.yaml"]
    volumes:
      - {type: bind, source: ./config/tunnel-client.yaml, target: /etc/tunnel-client/config.yaml, read_only: true, bind: {create_host_path: false}}
      - {type: bind, source: ./data/connect-token, target: /etc/tunnel-client/connect-token, read_only: true, bind: {create_host_path: false}}
```

The config's target path matches the `--config=` argument, because that is the file the `connect` command reads.